An unauthorized plugin copy of a connector, such as `small-business:trello` in Cowork, does not mean "not connected" under the connector-neutrality rules of Anthropic's small-business plugin. If the owner's own entry is live, the connector is connected, and skills should not report it missing or ask the owner to authorize the copy. If only the unauthorized plugin copy exists, skills say once that the owner can authorize it from the plugin's Connectors tab or add the connector to their account directly. Neither option ranks above the other.